**Is it fine to change the default key on our Google Cloud Storage bucket?**

*We've set up customer-owned storage for Enterprise Frontier Safeguards on Google Cloud Storage. It's our bucket, and it's already activated, so I'd expect we can swap the default encryption key whenever we like. True?*

Leave it alone. The setup file you applied sets the bucket's default key, and you shouldn't change it. Anthropic compares keys every time you attach the bucket to a workspace, and the default key must be the one the bucket had at activation.

A mismatch makes the Admin API attach request fail with a 400 error. If you really want a different key for Enterprise Frontier Safeguards (beta), talk to your Anthropic account team first.